# Four Mistaken Assumptions About MCP Servers in Claude Managed Agents

An MCP server is an external server that exposes tools to an agent. These corrections apply to Claude Managed Agents over raw HTTP, under the beta header `anthropic-beta: managed-agents-2026-04-01`.

**Assumption 1: the server's credentials belong beside its URL.**
They do not. An entry in the agent's `mcp_servers` array carries `type`, `name` and `url`, and it is sent to `POST /v1/agents` with no auth in it. Secrets for that URL are stored in a vault.

**Assumption 2: the vault is attached when the agent is created.**
The attachment happens at session creation. `vault_ids` is a field of the `POST https://api.anthropic.com/v1/sessions` body, and the vault it names contains the credentials for the server URL declared on that session's agent.

**Assumption 3: one vault means a single string value.**
The field is an array, so even one ID is written inside brackets: `"vault_ids": ["vlt_abc123"]`.

**Assumption 4: an MCP toolset has to be the agent's only tool entry.**
It can share the array. An agent named `MCP Agent` on `claude-opus-5-6`, with a server declared as `my-tools`, uses this list:

```json
"tools": [
  {
    "type": "agent_toolset_20260401",
    "default_config": { "permission_policy": { "type": "auto" } },
    "configs": [
      { "name": "web_fetch", "enabled": false },
      { "name": "web_search", "enabled": false }
    ]
  },
  { "type": "mcp_toolset", "mcp_server_name": "my-tools" }
]
```

Both web tools are disabled here, and they should be turned on only for a job whose description requires the web. The `auto` policy means that a call may pause and wait for approval. In an unattended run the answer is `deny`, and `allow` should never be given to every paused call.